When a part and revision have no routing on record, the `quote-build` skill in the claude-for-manufacturing plugin still needs something to derive hours from, and when a routing is on record, it needs something to check that routing against. One artifact serves both cases. Read from the customer's drawing, it captures how the plant would make the part: stock, datums, each feature and its driving tolerance, setups and the list of operations. That artifact is the geometry estimate.